**Writing a lookup table from platform to model ID for Claude Fable 5. How many distinct strings do I need?**

Three strings cover all seven platforms:

| Model ID | Platforms |
| :---- | :---- |
| `claude-fable-5` | Claude API, Claude Platform on AWS, Microsoft Foundry, Claude Models on Google Cloud (Google managed), Claude Models on Google Cloud (Anthropic managed) |
| `anthropic.claude-fable-5` | Amazon Bedrock |
| `global.anthropic.claude-fable-5` | Amazon Bedrock (bedrock-runtime) |

Key the table on the specific platform, not on the cloud vendor. A single "AWS" key can't work, because each of the three AWS options uses a different ID. Both Google Cloud offerings, on the other hand, share the plain `claude-fable-5`.